**What does the code look like for keeping my app's tool list synced with an MCP server?**

Here is Python pseudo-code for an AI application using the Model Context Protocol (MCP), version 2026-07-28. It illustrates the flow and isn't a drop-in implementation:

```python
# Pseudo-code for AI application notification handling
async def follow_tool_changes(client):
    async with client.listen(tools_list_changed=True) as sub:
        async for _event in sub:
            tools_response = await client.list_tools()
            app.update_available_tools(client, tools_response.tools)
            if app.conversation.is_active():
                app.conversation.notify_llm_of_new_capabilities()
```

The function opens a listen subscription for tool list changes. On each event it lists the tools again, updates the application's registry with the result, and tells the LLM about the new capabilities only if a conversation is active. The server must have declared `"listChanged": true` in its tools capability, and because delivery is best effort, clients should also poll.